Cypress Cloud is the name of the connector included in the Cypress plugin for Claude, a plugin listed in the Claude marketplace on claude.com. The connector connects to `mcp.cypress.io`. It appears first under "What's included" on the plugin's listing, ahead of six skills. The listing describes the Cypress Cloud connection as a way to see test results and use data to manage a test suite.